A manufacturer that keeps its own storage bucket emails its quality-inspection software vendor: could the vendor's team answer an open review item on its behalf? The vendor's developer looks for a way to do so, and considers replying with a link to Anthropic's FAQ.

The vendor offers Enterprise Frontier Safeguards (EFS) through its Claude-based product, and the item is a Safety Case. Who reviews it depends on who holds the bucket. Since the manufacturer holds its own, it reviews its own Safety Cases, and the vendor can't respond to them.

The vendor still has a role, because a platform remains its customers' contact for Safety Cases. The manufacturer's question therefore landed in the right inbox. Pointing to the Enterprise Frontier Safeguards FAQ would not settle it, as that FAQ doesn't cover a company that gets EFS through a platform.